**Applying several formats to a Claude doc without a mouse**

Someone who wants to apply two or three formats to selected text in Claude Docs can do it in one visit to the formatting toolbar, since focus stays there after each formatting button is used. Pressing Tab in the text won't get there, no matter how many times it's pressed. A screen reader's cursor may arrive on the toolbar some other way, but then buttons like "Link" and "Comment" ask for the proper shortcut before they're used. That shortcut is Cmd+F6, or Ctrl+F6 on Windows.